**Code review: a helper that removes one plugin from a Claude Tag Bundle (Python SDK)**

The pull request adds a helper for the Claude Tag API (beta, Claude Enterprise only). A Bundle is the object that loads plugins into Claude's sessions in the Slack channels and workspaces it's attached to.

```python
client = anthropic.Anthropic()

def remove_plugin(bundle_id, plugin_id):
    current = client.beta.organization.claude_tag.bundles.plugins.retrieve(bundle_id)
    keep = [p for p in current.plugin_ids if p != plugin_id]
    result = client.beta.organization.claude_tag.bundles.plugins.update(
        bundle_id,
        plugin_ids=keep,
    )
    return result.plugin_ids
```

**Approved: the read-then-write shape.** `update` replaces the whole list, so building `keep` from a fresh `retrieve` is correct. The response carries the new list in `plugin_ids`. There is no need to filter out entries that don't load, because they can be sent back.

**Note: keep the two calls close together.** A plugin that someone adds in claude.ai after the read is missing from `keep`, and the update removes it.

**Change requested: handle the last plugin deliberately.** If the target is the only entry, `keep` is empty. An empty list removes every plugin, and the rules for plugin updates describe how to send one, so check them for this case.

**Change requested: add a confirmation step.** The PR description calls removal reversible, which isn't always true. The API can't add some removed plugins back, such as one limited to a group of members. Organizations with restricted changes might be unable to add any back.

**Change requested: warn callers about interruptions.** An update can end a running session in a channel that uses the Bundle and start a new one in its place.